An engineering manager at a meal-kit company is writing team conventions and gets stuck on one line: how to name Claude models in code. Her draft explains from memory why some names carry a date and others do not, and a reviewer has marked it "are we sure?"

She can link to the authoritative explanation. Claude Platform's Model IDs and versioning page describes how model IDs, aliases and pinned snapshots work:

https://platform.claude.com/docs/en/about-claude/models/model-ids-and-versions

The team's own menu-description generator supplies a concrete example for the conventions. It runs on Claude Haiku 4.5, which has two names on the Claude API. The dated `claude-haiku-4-5-20251001` is the pinned snapshot, and the undated `claude-haiku-4-5` is a convenience alias that resolves to that snapshot. For the general rules behind such pairs, her draft can send readers to the versioning page.